# Signing algorithms in MCP Registry domain-based authentication

Publishing to the official MCP (Model Context Protocol) Registry, which is in preview, requires authentication. Domain-based authentication comes in two forms, `mcp-publisher login dns` and `mcp-publisher login http`, and both depend on a keypair. The publisher keeps the private key and makes the public key available in a proof record, either as a DNS TXT record or as a file served at `/.well-known/mcp-registry-auth`.

A proof record looks like this:

```text
v=MCPv1; k=ed25519; p=CmELkdW27Q+pySZRD1ezkXAG/SbeDhGWAjtuKKMKixg=
```

The algorithm is therefore stated in two places. The published record declares it in the `k=` field, and the `mcp-publisher` CLI takes it from the `--algorithm` flag at login. These two values have to agree, under DNS and HTTP authentication alike.

A disagreement fails in either direction. A timestamp signed with Ed25519 does not verify against a record that declares `ecdsap384`, and an `ecdsap384` signature does not verify against a record that declares `ed25519`.

When `--algorithm` is omitted, `mcp-publisher` uses `ed25519`. That default makes the two kinds of record behave differently on the command line:

| Published `k=` value | `--algorithm` omitted | What the login needs |
| - | - | - |
| `ed25519` | Algorithms agree | The default is sufficient |
| `ecdsap384` | Verification fails | `--algorithm` set to `ecdsap384` |

A publisher whose record reads `k=ecdsap384` has to name that algorithm explicitly, since the default selects the other one. Each login attempt prints an `Expected proof record:` line, and comparing its `k=` and `p=` values with the published record shows whether the command and the record agree.